`moved`, `removed` and `prevent_destroy` each cover a different refactoring need in the Anthropic Terraform provider, and all three help you avoid archiving resources:

- A `moved` block changes a resource's address. It can't change the resource's type.
- A `removed` block with `lifecycle { destroy = false }` stops Terraform from managing a resource.
- `lifecycle { prevent_destroy = true }` goes on anything that a mistaken plan must never archive.